**Asking Claude about live treasury data**

A finance team that wants to look up its bank accounts, balances or cash flows from within Claude needs a way for Claude to reach the live figures. Transactions, payments, forecasts and treasury policies raise the same need. For teams whose treasury data is held in the Atlar platform, the Claude marketplace lists a connector for this purpose. It is named Atlar, and it lets Claude query those kinds of live data.